# Handover memo: when the admin behind your Terraform login changes roles

**To:** the new owner of our organization configuration
**About:** the Anthropic Terraform provider on the Claude API

Our service accounts, workspace service accounts and federation resources have been applied with Priya's login, which holds `org:admin`. Priya moves to a product team next week and stops being an organization admin. This is what to expect.

**The scope alone won't carry the login.** Once the person behind an `org:admin` login is no longer an organization admin, the API answers "not found" for those three kinds of resource. A federation profile or login that never had `org:admin` gets the same reply. Only an API key is refused in plain terms.

**Terraform stops instead of guessing.** Because these resources are already managed, `terraform plan`, `terraform apply` and `terraform destroy` halt with a message like "Cannot tell whether the resource exists". The resources remain in state.

**Copying her token elsewhere changes nothing.** A token in `ANTHROPIC_AUTH_TOKEN` or in the block's `auth_token` counts as the credential it came from, which is still Priya's login. A token from the federation environment variables would count as a federation profile, and its rule would need `org:admin`.

**The repair has two conditions.**

1. The provider block that manages these resources gets a credential with `org:admin`.
2. The user or service account behind that credential has the admin organization role.

With both in place, run the failed command again.

**Plan for one Console visit.** If you choose federation for the replacement, note that managing a federation rule that grants `org:admin` requires the Claude Console. It is among the changes that Terraform can't make even with that scope.